# Code review: a threat-modeling agent with the wrong tools and no output check

A teammate adapted the threat-modeling step of the Claude Cookbook vulnerability detection agent (April 22, 2026), which uses the Python Claude Agent SDK to read a C program and write `THREAT_MODEL.md`. The submitted version:

```python
tm_options = ClaudeAgentOptions(
    model=MODEL_NAME,
    cwd=str(TARGET_DIR),
    allowed_tools=["Read"],
)
# ... run both turns ...
threat_model = (TARGET_DIR / "THREAT_MODEL.md").read_text()
```

**Comment 1: the tool list does not match the job.** The agent has to read the source and also produce a file. The recipe allows `Read`, `Write` and `Edit` and sets `permission_mode="acceptEdits"`.

**Comment 2: the shell tool is not blocked.** The recipe's engagement context, a text block recording the scope of the assessment, describes the target as read-only source with no execution. The recipe pairs that with `disallowed_tools=["Bash"]`.

**Comment 3: the system prompt is missing.** The recipe uses the Claude Code preset with the engagement context attached. Its full configuration, where `TARGET_DIR` is the directory holding the code and `ENGAGEMENT_CONTEXT` is that scope text:

```python
MODEL_NAME = "claude-opus-4-7"

tm_options = ClaudeAgentOptions(
    model=MODEL_NAME,
    cwd=str(TARGET_DIR),
    system_prompt={"type": "preset", "preset": "claude_code", "append": ENGAGEMENT_CONTEXT},
    allowed_tools=["Read", "Write", "Edit"],
    disallowed_tools=["Bash"],
    permission_mode="acceptEdits",
)
```

**Comment 4: the code assumes the file exists.** Asking an agent to write a file does not confirm that it did. After the second turn the recipe tests for the file, raises a `RuntimeError` with a message that points to the trace, and loads the text only when the check passes:

```python
tm_path = TARGET_DIR / "THREAT_MODEL.md"
if not tm_path.exists():
    raise RuntimeError("interview agent did not write THREAT_MODEL.md; check the trace above")
threat_model = tm_path.read_text()
```

Running this agent on any real codebase requires authorization to assess that code.